**`user.tool_confirmation` with `"allow"` when async tools are in use**

`user.tool_confirmation` with `result` set to `"allow"` releases one paused tool call in Claude Managed Agents (beta). In a session with async tools, the released call can start running while an earlier call is still waiting for your decision. An unanswered confirmation request therefore does not hold back a later call that you have already allowed. Keep this in mind when the later call depends on the earlier one having run.